`Anthropic.Beta.BetaTextBlock` is the type named in the guard that pulls reply text out of a `client.beta.messages.create` response in the Claude TypeScript SDK. Code using compaction, the beta feature that summarizes earlier context server-side (Fable / Mythos 5/5.1/5.2, Opus 4.6+, Sonnet 4.6+), works with the beta types. Its history array is `Anthropic.Beta.BetaMessageParam[]`. The `?? ""` fallback yields an empty string when no text block is found.

```typescript
const messages: Anthropic.Beta.BetaMessageParam[] = [];

// after the client.beta.messages.create call:
const text =
  response.content.find(
    (b): b is Anthropic.Beta.BetaTextBlock => b.type === "text",
  )?.text ?? "";
```